**`change.md` versus `change.patch`: why both?**

*Each `v1/`, `v2/` folder from our `/claude-api hillclimb` run has the two files. Seems redundant, and I'm tempted to keep only one.*

They record different things, and the file names in this layout are an exact contract, so keep both. `change.md` comes from the analyzer and says what changed that round and why. `change.patch` is the actual diff applied to your Claude app's codebase. The round's eval output sits next to them:

```
v1/
  change.md
  change.patch
  results.jsonl  summary.json  traces/<id>_rep<k>.json
```

Each round directory therefore holds the reasoning, the edit, and its own results, summary header and transcripts.